To keep a video prompt down to action and quoted speech, labelled reference images carry the look of the product, the person and the place. `@Image3` stands for the scene, `@Image2` for the avatar and `@Image1` for the product, with a separate `--reference-image` flag per file:

```
@Image2 in @Image3, holds @Image1 toward camera.
```

When the setting is something like an office desk POV, a kitchen or a bathroom mirror selfie, Claude checks whether a photo of the user's actual room is available. This is the pattern that the QuickDesign CLI skill prescribes for UGC videos made with Seedance 2.0 R2V.